`CreateWebhook`, `UpdateWebhook`, `DeleteWebhook` and `RotateWebhookSecret` are the write actions for `/v1/webhooks` on Claude Platform on AWS, where each API route maps to an AWS IAM action prefixed `aws-external-anthropic`.

| Action | Route |
| --- | --- |
| `CreateWebhook` | `POST /v1/webhooks` |
| `UpdateWebhook` | `POST /v1/webhooks/{id}` |
| `DeleteWebhook` | `DELETE /v1/webhooks/{id}` |
| `RotateWebhookSecret` | `POST /v1/webhooks/{id}/regenerate_signing_secret` |

A policy blocks every webhook write route only when it denies all four. Reads are handled by `GetWebhook` (`GET /v1/webhooks/{id}`) and `ListWebhooks` (`GET /v1/webhooks`).